J.P. Morgan Asset Management (55ip), a connector in the Claude marketplace for existing 55ip clients only, lists appreciated or legacy holdings among the situations it can help address. The listing suggests using it to assess how a portfolio with embedded gains may transition toward a new investment strategy while managing potential tax consequences. The result is an assessment in proposal form, since the connector does not create transactions.